A podcast production company runs transcript-editing agents on a self-hosted Managed Agents server. The review page reads **Last checked 6 of 9 sessions**, and the producer wants to know which three were missed. She has been guessing by comparing session lists by hand.

Risk detection shows only a count on the page, but the server log names the sessions. Search it for these four strings:

```
call failed
no usable reply
session not reviewed
session left out
```

There are a few possible explanations. Sessions are left out when they're too large, and also when the check reached a limit. A gap that keeps growing suggests a different problem: the server might have lost access to the model. In that case, confirm that the server's inference credential can call `claude-haiku-5-5`, and read the `status` on any `call failed` line for the inference provider's answer.